Carlos administers Slack for a marketing agency and is about to connect a second workspace to Claude. With the first one, he kept a calendar reminder to check which model it was using, because it had held on to the model that was the default on the day he connected it.

For the new workspace, a change to Claude Tag, through which Claude replies in Slack, applies. The release notes for Claude Code 2.1.282, dated September 24, 2026, reported that newly connected Slack workspaces were changed to follow the current default model. Earlier, a workspace kept whichever model was the default at connection time. The change was stated for newly connected workspaces, so it covers the one that Carlos connects now: it tracks the current default model.